**A tutorial's install line for Claude Managed Agents in PHP lists two packages. Is the second one a typo?**

It isn't. The install command for using Managed Agents from PHP names both the Anthropic SDK and Guzzle:

```bash
composer require "anthropic-ai/sdk" "guzzlehttp/guzzle"
```

That single Composer command adds `anthropic-ai/sdk` and `guzzlehttp/guzzle` to the project. Afterwards you import `Anthropic\Client`, construct it, and reach the Managed Agents calls under the beta namespace, such as `$client->beta->agents` and `$client->beta->sessions`. Check which SDK version you ended up with, too: Anthropic's PHP examples for Managed Agents need 1.0.0 or later.